A URL longer than 8 KiB gets refused by Claude in a chat conversation, which leaves the person able only to decline. A remote MCP server that builds long addresses should measure them before sending. This cap is the link length limit for link requests, one of the two request kinds (the other is a form) in MCP elicitation, the Model Context Protocol feature on specification version 2026-07-28 for collecting input during a tool call.